**Decision guide: deploy or victim under `incident-triage-runbook`**

This guide follows the branch point in the `incident-triage-runbook` skill, the SRE runbook in the "Ship Your First Managed Agent" workshop of anthropics/cwc-workshops, which runs against a fictional e-commerce stack.

**The test.** Set the recent deploy timestamps beside `p99_latency_ms` and `error_rate` for the service that was paged, and say how much time separates a deploy from the change in the metric. If the exact metric name is uncertain, request a nonexistent one from the workshop's `get_metrics` tool, which responds with the names that are available.

**If a deploy lines up.** Fetch that deploy's diff and read it, comparing it with the runbook's list of known failure patterns. Grep the log afterwards, to verify what the diff suggested. The closing line of the reply names the commit:

> **Root cause:** `<sha>` — one sentence on the mechanism.

**If no deploy lines up.** The paged service may be suffering from a problem elsewhere. Look at `db_pool_utilization` for checkout, cart, auth and inventory, then at the upstream dependencies `db-primary`, `db-inventory` and `idp.internal`. The aim is to identify what moved first. When the cause is not a deploy, the root-cause line keeps its shape, but a component or upstream dependency such as `db-primary` or `stripe-api` takes the place of the SHA, and the explanation remains a single sentence.

**If the service is the victim of another page.** When the agent was given an incident id, it also writes a findings JSON file. That file's `caused_by_incident` field, `null` in the template, takes the incident id of the other page.